One folder per task, each with its own logbook, is the structure that the Baton plugin uses for long-running work in Claude Code. Maintaining it falls to four hooks that run locally. When a session begins, `SessionStart` fires. Submitting a prompt triggers `UserPromptSubmit`, and the end of Claude's response triggers `Stop`. The fourth hook in Baton's set is `PostToolBatch`.